# Design note: one service, two Claude API workspaces

**Problem.** Our service sends Claude API requests for all of our customers (end customers). Some are eligible for zero data retention (ZDR) under the Platform Zero Data Retention terms and some aren't. For covered models, the first group uses a ZDR workspace and the second a workspace with 30-day retention.

**Routing.** Because the workload serves both groups, it chooses a workspace for each request from our eligibility results. Migration has a cost: some resources are scoped to a workspace, and after changing workspaces the workload can't reach those in the old one. We list the scoped resources we use before switching.

**Stored results.** Each result also supplies the mark that we write to the end customer's user profile with `POST /v1/user_profiles/{id}` under the `platform-efs-attestation-2026-11-05` beta. The key is `efs_edc_20261119` inside `policy_attestations`. A match on Anthropic's eligibility list is written as follows, with the matched version's ID:

```json
{"type": "list", "eligibility_list_id": "elst_..."}
```

An end customer who meets criteria that Anthropic approved in writing gets this value:

```json
{"type": "policy"}
```

The update leaves other keys in `policy_attestations` unchanged.

**Workspace settings.** New workspaces inherit nothing from existing ones. Spend limits and rate limits get checked on both before use, as do data residency settings for a deployment on US-only inference. An organization whose ZDR terms were signed outside the Verification Portal asks its account team before sending traffic through a new workspace.

**Acceptance test.** One request goes through each workspace, and the test passes when the `anthropic-workspace-id` response header equals the intended workspace's ID. Before ZDR access is on, the test uses a model that doesn't require data retention.